On a low alignment rate in an nf-core RNA-seq run, the nextflow-development skill's troubleshooting reference, part of Anthropic's bio-research plugin, gives three suggestions. It advises verifying that the genome matches the species, checking FastQC for adapter contamination, and trying a different aligner with this flag:

```bash
--aligner hisat2
```